**I'm new to this and just want something I can paste into a terminal to fetch one compliance group from the Claude API. What does the command look like?**

Here is a curl call to the Get Compliance Group endpoint, `GET /v1/compliance/groups/{group_id}`:

```bash
curl https://api.anthropic.com/v1/compliance/groups/$GROUP_ID \
    -H 'anthropic-version: 2026-10-21' \
    -H "Authorization: Bearer $ANTHROPIC_COMPLIANCE_API_KEY"
```

Two shell variables need values first. Set `GROUP_ID` to the group's tagged ID, which looks like `rbac_group_abc123`, and set `ANTHROPIC_COMPLIANCE_API_KEY` to your compliance API key. The first `-H` line sends the API version, `2026-10-21`, and the second sends the key as a Bearer token. A successful call returns status 200 with the group's details in JSON.